**Q: So when someone joins my Zoom Video SDK session on Windows, I should subscribe to their video right away in `onUserJoin`, shouldn't I?**

You should not. The Zoom plugin's "SDK Architecture Pattern" guide in anthropics/knowledge-work-plugins says not to subscribe yet in `onUserJoin`. Wait for `onUserVideoStatusChanged`, another callback of your `IZoomVideoSDKDelegate`, because that is when video is ready. Loop over the user list with `GetCount()` and `GetItem(i)`, check that each user's video is on, and then subscribe through the user's canvas:

```cpp
void onUserVideoStatusChanged(IZoomVideoSDKVideoHelper* helper,
                              IVideoSDKVector<IZoomVideoSDKUser*>* userList) override {
    for (int i = 0; i < userList->GetCount(); i++) {
        IZoomVideoSDKUser* user = userList->GetItem(i);
        if (user->GetVideoPipe()->getVideoStatus().isOn) {
            user->GetVideoCanvas()->subscribeWithView(hwnd, aspect, resolution);
        }
    }
}
```